**Having the Messages API store a conversation**

To get the Claude API to hold a conversation for later turns, the opening call to `POST /v1/messages` must carry everything: all `messages`, plus `system` and `tools`. What gets stored covers both that input and the reply Claude writes, and the response `id` is the handle for it. This opening call is the create request of a message thread, a beta feature (header `message-threads-2026-08-12`), and it is marked by one extra field, `"thread": {"type": "create"}`.